Purchasing data in the Claude for Manufacturing plugin has three parts: who the suppliers are, what was ordered from them and what was received. Oracle NetSuite answers with the `vendor`, `purchaseorder` and `itemreceipt` records. On Infor M3, suppliers come from `CRS620MI_SearchSupplier` and `PPS115MI_LstAltSupplier`, receipts come from `PPS200MI_LstReceiptsByPO`, and purchase orders come from `PPS200MI_SearchHead` and `PPS200MI_LstLine`.